Consider an internal tool that can only be used through its web forms or its desktop windows, with no API behind it. An agent can still operate it if Claude works through a web browser or a desktop. Anthropic's Python and TypeScript SDKs support this with the browser toolset, for software reached through webpages, and the computer toolset, for software on a desktop. Each is in beta, and each needs a driver from you to operate the environment.